**Q: How do I kick off a flag migration with the Confidence plugin in Claude Code? Looking for the actual commands.**

Migrations run through slash commands, which are commands you type in Claude Code that begin with `/`. The Confidence plugin's marketplace listing gives these, one per platform you are migrating from:

```
/confidence:migrate-posthog
/confidence:migrate-statsig
/confidence:migrate-eppo
/confidence:migrate-optimizely
```

Pick the command that matches where your feature flags currently live: PostHog, Statsig, Eppo or Optimizely. A team moving its flags from PostHog to Spotify Confidence would use `/confidence:migrate-posthog`, for instance. Each migration then plans the flags, plans the code changes and executes, so you can review every step before committing.